Metrics from a Dagster+ deployment are reachable from Claude through four tools whose names end in `_metrics`. Assets are covered by `get_asset_metrics`, asset selections by `get_asset_selection_metrics`, jobs by `get_job_metrics` and the deployment by `get_deployment_metrics`. One more deployment tool, `get_deployment_info`, sits beside them. The five appear in the tool list of Dagster+ MCP, a plugin in the Claude marketplace.